Instruction/explanatory text is the italic text in the clinical trial protocol template of the clinical-trial-protocol skill in Anthropic's anthropics/healthcare repository. It gives information on the content that should be included and notes if a section should be left blank. Many headings, for example, carry the instruction "No text is to be entered in this section; rather it should be included under the relevant subheadings below." The template says this text should be deleted from the protocol, along with its footnotes.